An hour before a board meeting, a nonprofit director named Gareth opens his fundraising deck in Google Slides to have Claude tighten a few slides. He is met with "This document's Claude add-in script is out of date".

The message comes from Claude for Google Workspace, the extension that adds a Claude sidebar to Google Docs, Sheets, and Slides, in beta for Pro, Max, Ultra, Team, and Enterprise plans. It means that Google is still serving an older version of the extension to this file. Gareth should reload the file and then reopen Claude through Extensions > Claude > "Open Claude". If the message persists for more than a few minutes, the remaining step is to try again later.